Being fastest is not enough for a Claude API setup to be picked at the end of a measured latency search on an eval. The model x effort x thinking configuration, along with the set of changes switched on with it, has to pass the quality bar and stay inside the cost limit per task. Where a limit was placed on a second wait alongside the one being optimized, that must hold too. A configuration meeting all of this is called eligible.